**We want Claude Code to deploy freely in dev but need sign-off for production. Do we write separate hooks for each environment?**

A single PreToolUse hook on the MCP release tools can decide per environment. In the AI-native SDLC playbook it produces three tiers:

- **Dev:** `release`, `status` and `rollback` are on the allowlist. The hook allows `release`, and nobody approves.
- **Staging:** the same three tools are allowlisted. The hook asks, in which case the engineer approves, or it allows `release` from the pipeline on main, where the approved merge counts as the approval.
- **Production:** only `status` and `rollback` are on the allowlist. `release` is denied unless the hook allows it, and the release manager approves through the change ticket.